The task decides which tools a Claude Managed Agents (beta) agent should have, and tools it has no need for should be left off. Generating Fibonacci numbers with a short Python script is the quickstart's task, and nothing in it involves searching or fetching pages. Its Python definition therefore lists `web_search` and `web_fetch` under `configs` with `enabled` set to `False`, inside the `agent_toolset_20260401` entry that provides the prebuilt tools.

```python
tools = [{
    "type": "agent_toolset_20260401",
    "configs": [
        {"name": "web_search", "enabled": False},
        {"name": "web_fetch", "enabled": False},
    ],
}]
```